After three seasons of touring, a theater company's stage manager has lighting plots, cue sheets and venue contracts scattered through Zoho WorkDrive. He wants help finding last spring's cue sheets, tidying the folders and adding this week's rehearsal notes.

The Zoho WorkDrive MCP connector, listed in the Claude marketplace, covers each of these jobs. According to its listing, the connector can search, access, organize, upload, and manage files and folders across WorkDrive. Locating the old cue sheets is a search, and opening them is access. Sorting the touring folders is organizing, and adding the rehearsal notes is an upload.

Because the connector enables AI assistants to manage files and folders using natural language, he can make these requests in everyday words. He starts from the "Add to Claude" link on the Zoho WorkDrive listing.